A two-person tooling team at an architecture firm wants Claude to search an internal project archive. They run one cluster, install with Helm, and are unsure whether they need to start making certificates.

For an MCP tunnel in Claude Enterprise, they should use a setup token when none of the reasons for your own certificates applies. Four checks settle it:

- The deployment can have a setup token and access to `api.anthropic.com`.
- The certificate authority (CA) key can be in the deployment.
- They don't deploy with `kubectl apply` or Kustomize.
- No clusters need to share one CA.

All four hold for this team, so a setup token fits. The setup component of the tunnel stack, the tunnel software they deploy, creates and adds the CA and issues and renews the server certificate. The team must still replace the CA in time for its expiry.